Claude Enterprise's MCP tunnel covers Model Context Protocol (MCP) traffic that flows between Anthropic and the tunnel stack you deploy in your own network. It does this with three layers. First, the tunnel client opens an outbound TLS connection and authenticates it with a connect token. Second, a TLS session encrypts traffic from Anthropic to your proxy through the tunnel. Third, each MCP server uses OAuth sign-in. Threats remain even with all three in place, including an attacker who impersonates your proxy.